A desktop support engineer at a publishing house drafts a small script to stamp the company's name onto each laptop's Claude Desktop install. Her idea is that crash reports reaching Anthropic could then be recognized as coming from her company.

She can drop the script. The publishing house manages Claude Desktop through the Enterprise Admin Console, and in that deployment the app automatically attributes crash reports and product analytics to the organization. Product analytics are also attributed to the signed-in user's Claude account, so they are tied to both the organization and the person. Crash reports are part of essential telemetry, and product analytics are the non-essential telemetry. Both kinds are on until an administrator turns them off on the console's **Telemetry & updates** page, and neither contains prompt or response content.